**Worked example: three history edits on one Claude API request**

An agent harness running on Claude Fable 5.1 has accumulated features over time. Claude Fable 5.1 uses preserved thinking: a `thinking` block stays valid only if the system prompt, tools and messages before it come back unchanged. A test conversation loses its reasoning, and the diagnosis header names a single cause while the kind says `multiple`. That is expected when edits overlap, since the Claude API describes only the earliest one, the cause behind the first block that failed.

To see everything, the developer runs `prefix_diff.py` on the first-break pair, the two consecutive requests where the history first diverged:

```
system[0] changed at char 78
messages[0] (user) content[0] (text) changed
messages[2] (user) content[1] (text) removed
```

Each of these attribution lines stands for one edit made at one place in the code. Stacked edits like these are the normal situation in a harness that grew gradually, and the work is organized by line rather than by break pattern. The developer ranks the three lines and writes three diffs, so each result is attributable and each revert is clean.

Suppose the first line comes from a date rendered into the system prompt. After that diff, the tool prints:

```
messages[0] (user) content[0] (text) changed
messages[2] (user) content[1] (text) removed
```

The `system[0]` line has disappeared, which is the proof that this fix is right. The replay probe, which resends conversations and counts dropped blocks, would still show an unchanged count at this point because two edits remain. The developer postpones the probe until both are cleared.